Seating charts for small dinners are easy, while a 300-guest wedding with feuding relatives is hard. The developer of a seating-planner app handles this with a formula that converts the guest count into a number of reasoning tokens and sends it like this:

```text
thinking: {type: "enabled", budget_tokens: N}
```

That is manual extended thinking, and both Claude Fable 5.2 and Claude Mythos 5.2 answer it with a 400 error on the Messages API. These models use adaptive thinking, which is always on: the model determines when to think and how much.

The control that fits is the effort parameter, which sets how deeply the model thinks. All five effort levels are supported on both models, and `high` is the default. The developer removes the token formula and maps event size to an effort level. Skipping reasoning for tiny dinners with `thinking: {type: "disabled"}` also returns a 400 error.